An MCP server gets a `traceparent` from the Claude API in two situations. One is that an OpenTelemetry destination receives the spans of the originating request. The other is that the caller supplied its own `traceparent` header. This trace context propagation works for servers attached through the Managed Agents MCP connector as well as the MCP connector of the Messages API.